**Q: Can two of my MCP tools share a name if they do different things?**

Not within the same namespace, if you follow SEP-986. That Model Context Protocol (MCP) proposal, created on 2025-07-16 and now in Final status, says tool names SHOULD be unique within their namespace. The recommendation is scoped to the namespace, not stated as a global rule across all of MCP. To tell related tools apart, the format allows hierarchical and namespaced names built with dots and forward slashes, such as `admin.tools.list` or `user-profile/update`. SEP-986 records the design as accepted and omits later protocol changes, so the current MCP specification and its changelog have the final word.